Having a trustworthy AI handle every feature the team had in mind was the principle around which one digital marketing platform was built in its entirety. That account comes from João Sobreira, co-founder of Advolve, who gave the company's AI-native character as the reason. His remark appears in Anthropic's customer story about Advolve, whose platform uses Claude to automate digital customer acquisition.